**Q: Why would the preserved-thinking probe refuse to score a turn when the Claude API clearly answered without an error?**

Check that response for a `thinking_mismatch_allowed` entry. `drop_block_probe.py`, the script that replays captured conversations to measure thinking-block drops on models such as Claude Fable 5.1, always sends `thinking.block_binding.prefix_mismatch_behavior` under the beta header `thinking-binding-controls-2026-08-01`. A request that sets that field never gets `thinking_mismatch_allowed` in `input_transformations`. When the entry appears anyway, the probe concludes that the field was stripped before reaching the API. It marks the turn as not evaluated and the run as inconclusive, so look at whatever rewrites the request body en route.

Separately, the probe flags as `WARN` any `reason` other than `prefix_binding_mismatch`, `model_binding_mismatch` or `organization_binding_mismatch`.